What happens after a contract's amendment history has been laid out is the lawyer's decision: "The tree is the output; the lawyer picks." The tree in question is a list of next steps whose five default branches are draft the X, escalate, get more facts, watch and wait, and something else. Claude is expected to tailor them to the report just written. Closing with this next-steps decision tree, per `## Outputs` in the plugin's CLAUDE.md, is an instruction of the amendment-history skill in the commercial-legal plugin of Anthropic's claude-for-legal repository.